Seeing where each request from a Python program goes, and which status code Claude API traffic returns, takes one short function. It prints a line before forwarding the request with `call_next(request)`, prints another afterward, and gives the response back unchanged. The four names it needs from the SDK are all imported from `anthropic`. In the Anthropic Python SDK this function is a middleware, and passing it as `middleware=[logging_middleware]` at client creation registers it.

```python
from typing import Any

from anthropic import Anthropic, APIRequest, APIResponse, CallNext


def logging_middleware(request: APIRequest, call_next: CallNext) -> APIResponse[Any]:
    # Before the request
    print(f"-> {request.method} {request.url}")

    # Forward the request to the next handler
    response = call_next(request)

    # After the request
    print(f"<- {response.status_code}")

    return response


client = Anthropic(middleware=[logging_middleware])
```